Sign in with Claude, currently a beta service, can stop working for a person who has used it before, so it should never be an account's only login method. Some members of Claude Enterprise organizations can't use it, even if they originally signed up that way. People who delete their Claude account lose it too. Anthropic doesn't tell your app about such a deletion, and you decide what becomes of that person's account in your product. Give each account an alternative way to log in.